**Q: How long is the final report from the initiating-coverage skill supposed to be?**

Task 5 (Report Assembly) of the initiating-coverage skill, part of the equity-research plugin in Anthropic's GitHub repository anthropics/financial-services, specifies a final equity research report delivered as a DOCX file. It should run 30-50 pages and 10,000-15,000 words, and the lower bounds are stated as minimums: at least 30 pages and at least 10,000 words.

The specification also sets the visual content. The report calls for 25-35 embedded charts as PNG or JPG images and 12-20 comprehensive financial tables. Density is specified as 60-80% page coverage.